**Q: What exactly should my generator yield for a plain text message in the TypeScript Claude Agent SDK? A bare string?**

Yield an `SDKUserMessage` object. The type is exported by the package `@anthropic-ai/claude-agent-sdk`, and a text message looks like this:

```typescript
import type { SDKUserMessage } from "@anthropic-ai/claude-agent-sdk";

async function* messages(): AsyncGenerator<SDKUserMessage> {
  yield {
    type: "user",
    message: {
      role: "user",
      content: "Explain in two sentences what a message queue does.",
    },
    parent_tool_use_id: null,
  };
}
```

The object has three top-level fields. `type` is `"user"`, `message` holds `role: "user"` plus your text in `content`, and `parent_tool_use_id` is `null`. The word `"user"` appears twice, once as the outer `type` and once as the inner `role`. Pass the generator as `query({ prompt: messages() })` to use it for streaming input, which sends multiple messages to one open session.